**Constructing values and reading lists: conventions of the `anthropic` crate**

Anthropic's Rust SDK for the Claude API, currently in beta, applies a small set of conventions across its types. Knowing them makes unfamiliar endpoints easier to read.

Values are never written as struct literals, which do not compile for SDK types. An optional field is filled through a setter that carries the field's own name, so a system prompt is added with `params.system("Be brief.")`. A type with several required fields offers `builder()` to begin and `build()` to finish.

Nullable fields need one more decision. In a request, leaving a field out and sending it as `null` are different acts, and `null` often clears a value that was stored earlier. Rust's `None` could mean either, so the SDK asks you to choose. Import `anthropic::OptionExt` and call one of two methods on the `Option` before passing it to the setter:

| Method | Effect of `None` |
|---|---|
| `.or_unset()` | The field is left out of the request |
| `.or_null()` | The field is sent as `null` |

Clients follow a convention too. `Client::from_env()` takes no arguments, while `Client::new(key)` accepts an API key that you supply. A program builds a single client and clones it wherever another handle is needed.

List endpoints return results in pages. Applying `.await` to a `list()` call yields one page and nothing more. To read the entire collection, write `.auto_pager()` in place of `.await` and loop on `try_next().await?`; the SDK then fetches all the pages for you.